Cloud SQL PostgreSQL is a plugin listed in the Claude plugin marketplace, where it carries the "Anthropic verified" label. Its listing describes its job in one line: "Create, connect, and interact with a Cloud SQL for PostgreSQL database and data." The plugin therefore covers three kinds of work, namely creating a Cloud SQL for PostgreSQL database, connecting to one, and interacting with both the database and the data stored in it.